**Questions and answers on the mcp-builder Python reference**

*What is the "Python MCP Server Implementation Guide"?*
It is the file skills/mcp-builder/reference/python_mcp_server.md in Anthropic's anthropics/skills GitHub repository, and it belongs to the mcp-builder skill. A skill is a folder of instructions, scripts and resources that Claude loads dynamically. This file offers best practices and examples, specific to Python, for implementing MCP (Model Context Protocol) servers using the MCP Python SDK.

*Which topics does it cover?*
Its overview lists five: server setup, tool registration patterns, input validation with Pydantic, error handling, and complete working examples.

*Where does it send Claude for the complete SDK documentation?*
The guide instructs Claude to use WebFetch to load `https://raw.githubusercontent.com/modelcontextprotocol/python-sdk/main/README.md`.

*Where does a tool's description come from?*
In FastMCP, the SDK's high-level framework for building servers, the docstring of the tool function automatically becomes the 'description' field. The guide's sample docstring has three parts. It first describes what the tool does. An Args part then lists each validated input parameter with its type, for example `param1 (str)` and `param2 (Optional[int])`. A Returns part closes it with "str: JSON-formatted response containing operation results".

*Why does the guide prefer "slack_send_message" to "send_message"?*
The aim is to avoid naming conflicts between tools, and including the service context in the name prevents overlaps. By the same advice, "github_create_issue" replaces plain "create_issue", and "asana_list_tasks" replaces plain "list_tasks".